**Where /help text and a skill's identifier come from**

The short text that /help shows for a Claude Code skill in the `skills/<name>/SKILL.md` layout comes from the `description` field of the skill's YAML frontmatter. The skill's identifier is held in a separate field, `name`, whose value matches the name of the directory containing the `SKILL.md` file. Anthropic's example-plugin in `anthropics/claude-plugins-official` illustrates the match: the file `skills/example-command/SKILL.md` carries this line.

```yaml
name: example-command
```